**Q: What are my options when a Claude conversation starts simple and later needs more effort, and does the choice matter for caching?**

You have two routes in the Messages API, and they treat the prompt cache differently.

1. **Per-message effort.** A `system` message inside `messages` sets the new level. The prompt cache is kept, but the model has to support this feature.
2. **A new top-level value.** You send a different `output_config.effort` on the next request. This can invalidate all or part of the prompt cache, because the top-level setting shapes the rendered prompt.

For a conversation that depends on cached earlier turns, per-message effort is the better fit where it's supported.